# Worked example: porting a Python script to the Claude Agent SDK

A developer has a script written for the Claude Code SDK (v0.0.x) and wants it on the renamed Claude Agent SDK. The script's single `query()` call sets no system prompt, so it has been running with Claude Code's system prompt, the old default.

She starts in a fresh environment and runs the two package commands:

```bash
pip uninstall -y claude-code-sdk
pip install claude-agent-sdk
```

The first command answers `WARNING: Skipping claude-code-sdk as it is not installed.` The environment never had the old package, so the warning is the expected result and she moves on. Her `requirements.txt` lists `claude-code-sdk`, and she changes that line to `claude-agent-sdk`.

Next comes the system prompt. Since v0.1.0 the default has been a minimal prompt, so she requests Claude Code's prompt through a preset dictionary passed to `ClaudeAgentOptions`, the Python options type. She also adds a second call that uses instructions of her own, which takes only a plain string.

```python
from claude_agent_sdk import query, ClaudeAgentOptions
import asyncio


async def main():
    # Claude Code's system prompt, requested explicitly
    async for message in query(
        prompt="Hello",
        options=ClaudeAgentOptions(
            system_prompt={"type": "preset", "preset": "claude_code"}
        ),
    ):
        print(message)

    # A custom system prompt
    async for message in query(
        prompt="Hello",
        options=ClaudeAgentOptions(system_prompt="You are a helpful coding assistant"),
    ):
        print(message)


asyncio.run(main())
```

Both calls use the same `system_prompt` argument. A colleague making the custom-prompt change in the TypeScript SDK would write `options: { systemPrompt: "You are a helpful coding assistant" }`.